**`dyld: cannot load` and `Illegal instruction` behind a killed Claude Code install**

Two known problems, `dyld: cannot load` on macOS and `Illegal instruction`, can be identified from the number that the Claude Code installer shows after `Installation was killed before it could finish`. The `dyld: cannot load` problem is the one to look into when a macOS install reports exit code 134. The `Illegal instruction` problem is the one to look into when the code is 132. A 134 on Linux has no matching fix and calls for a GitHub issue instead.